`extractPageId()`, the parser in QuickDesign's BFF backend, does not cleanly extract `view_all_page_id` from query strings. As a result, passing a full Meta Ad Library URL to `quickdesign spy add` has been observed to create garbage brand entries in Spy Brands, with the URL itself stored as the slug. The QuickDesign skill's workaround is to pull out the `view_all_page_id=...` value by hand and give the CLI only the number. For a URL ending in `?...&view_all_page_id=155577444523958`:

```bash
quickdesign spy add 155577444523958
```